A developer on a real-estate listing tool that uses Claude is building the company's S3 access roles by hand. Six of them have a statement for the encryption key. The seventh has none, and he suspects a copying mistake and is about to paste one in.

He should leave it out if that role's name ends in `media-erasure`. In Enterprise Frontier Safeguards customer-owned storage, the beta feature that keeps Sealed Safety Data in your own Amazon S3 bucket, this IAM role has a very narrow job. Anthropic uses it to list `media/` and to permanently delete object versions under that prefix. It does no other work, and it can do nothing with the bucket's KMS key.

A `media-erasure` role without any KMS permission is therefore correct. He can confirm this by comparing his copy with the CloudFormation template from the Claude Console.